**`ANTHROPIC_API_KEY` and credentials in Claude Code GitLab CI/CD**

`ANTHROPIC_API_KEY` is the key a Claude Code job uses for the Claude API, and in GitLab it should be added as a masked CI/CD variable, protected as well if needed. Never commit API keys or cloud credentials to your repository; always use GitLab CI/CD variables for them. Where possible, use provider-specific OIDC (OpenID Connect), which avoids long-lived keys. Claude Code's GitLab CI/CD integration is currently in beta.